**Why do I count 14 models for Managed Agents async tools in one place and 11 in another?**

Both counts are right, because they belong to different platforms. Async tools in Claude Managed Agents, a beta feature that lets an agent keep responding while its tool calls run, have two model lists:

| Platform | Models |
| --- | --- |
| Claude API | 14 |
| Claude Models on Google Cloud (Anthropic managed) | 14 |
| Claude Platform on AWS | 11 |

The Claude API and Claude Models on Google Cloud (Anthropic managed) share one identical list. Claude Platform on AWS leaves out three entries: Claude Mythos 5.2, Claude Mythos 5.1, and Claude Mythos 5. The Fable, Opus, Sonnet, and Haiku models on the 14-model list all appear on the AWS list too.